**New sessions that ignore the upgraded agent model**

An agent has been moved to a newer Claude model, but one service keeps starting sessions on the previous one. In Claude Managed Agents (beta), one cause is code that picks the model itself at the moment it creates the session, for example around `client.beta.sessions.create()` in Python. Changing the agent doesn't edit that code. Find each such place and give it the new model and the new model's settings. This per-session choice is the model override, and it's part of any migration between model versions.